**My company sets some Claude Code options centrally. Command-line arguments usually beat everything, so can't I override them with `--settings`?**

Not in Claude Code. Managed settings, which an organization deploys through a `managed-settings.json` file, an MDM policy, or server-managed settings, have the highest precedence. The `--settings` flag ranks second. Nothing in it or in your own user, project, or local settings files overrides a managed key.

Two exceptions exist. A flag such as `--model` can change some managed keys for a single session; that applies to certain keys only. And for a few security-sensitive keys, Claude Code honors a stricter value from a lower level over the managed value. To check whether managed settings are in effect on your machine, run `/status`.